**Amazon Bedrock and Claude Platform on AWS in SSH remote sessions**

Amazon Bedrock works in SSH remote sessions of Claude Desktop on third-party (3P) with a bearer token, identity provider sign-in or credential helper. Claude Platform on AWS works with an API key or credential helper. On a Linux or macOS host with a sign-in on the host, both also accept AWS sign-in (IAM Identity Center) or a named AWS profile; before Claude Desktop 20.12914.0, only a Bedrock named profile works that way. Both refuse those two kinds on Windows hosts, and refuse a named profile when `inferenceBedrockAwsDir` isn't below the user's home directory or when the folder is `~/.aws` with no `inferenceBedrockProfile`.